**Where the accounts and the cursor are in the response**

Code that parses a listing of service accounts from the Claude API reads two things from the returned object: the array of accounts and the pagination cursor. The accounts, typed as `BetaServiceAccount`, sit under the key `data`. The cursor sits under `next_page` and can be null, so parsers need to handle both a string and null there. This shape is what the beta List Service Accounts endpoint, `GET /v1/organizations/service_accounts`, sends back.